Tomás, an accountant, came back from lunch to find the Claude app gone from his Windows laptop. He filed a crash ticket. His colleague on a Mac had never seen anything like it.

The likely cause is Claude Desktop installing an automatic update. Once the app has downloaded an update, it restarts itself to install it after 10 minutes with no Claude window in use and no task running. It also waits while an export or import that someone started is still running. A lunch break easily meets those conditions.

What happens next depends on the platform. On macOS, Claude Desktop reopens by itself after the restart, so the Mac user may notice nothing. On Windows, it may stay closed until someone opens it. Tomás only needs to launch Claude Desktop again.